Bundles that Claude Tag manages form a category that the Claude Tag API leaves out. One example is a Bundle that Claude Tag creates for a channel. A Bundle is a named set of access, such as connectors and repositories, so an inventory built from List Bundles doesn't include these managed sets. An audit that lists the targets of each returned Bundle never reaches them either. The Claude Tag API is in beta and open to Claude Enterprise organizations only.